**Q: I'm new to this. We have a product feature with AI in it coming up. Who else does the ai-governance-legal triage step tell me to bring in?**

Product counsel. In Anthropic's claude-for-legal repository, the use-case-triage skill of the ai-governance-legal plugin instructs Claude to flag a product counsel handoff when the proposed use case is a new product feature involving AI. The suggested wording is: "If this use case is part of a product launch, loop in product counsel." Claude also points you to a launch review command, provided the product-legal plugin is installed:

```
/product-legal:launch-review
```

According to the skill, that command will detect the AI component and route back to the ai-governance-legal plugin.